Borrowing an upload snippet from a friend's old project, the author of a birdwatching app finds that it sends a header called `files-api-2025-04-14`. Her lockfile also pins a months-old copy of `@anthropic-ai/sdk`. She wants to store field guides for Claude and is unsure what to keep.

The header should go. Claude Platform's Files API, which stores files for Messages API requests to reference by `file_id`, is out of beta. `files-api-2025-04-14` belongs to older code, and current TypeScript code calls `client.files` with no beta header. That form needs `@anthropic-ai/sdk` version 0.119.0 or later, so the pinned package is upgraded first if it is older.

```typescript
const uploaded = await client.files.upload({
  file: await toFile(fs.createReadStream("field-guide.pdf"), undefined, {
    type: "application/pdf",
  }),
});
```

Here `toFile` is imported from the SDK. The Files API is not offered on Amazon Bedrock or Google Vertex AI.